A developer on a real-estate listing tool has just signed in through Anthropic's command-line tool, yet her requests don't seem to be using the new login. Her shell profile still exports a key from an old side project.

After `ant auth login`, both the Anthropic SDK and the `ant` CLI use the signed-in credentials automatically, with one exception: when the `ANTHROPIC_API_KEY` environment variable is set. Her leftover export triggers that exception, and the SDK and CLI read that variable automatically.

To use her sign-in, she removes the export from her profile and makes sure the variable is not set in the shell that runs her code. Her Claude Managed Agents (beta) script then needs no credentials in its Python source:

```python
from anthropic import Anthropic

client = Anthropic()
```